On a ferry with patchy internet, a Ruby program drafts passenger announcements with Claude. Some calls never get through and others run out of time, and the engineer ashore can't tell the reason from the crash reports.

The Anthropic Ruby SDK keeps the reason on the error. `Anthropic::Errors::APIConnectionError` has a `cause` that holds the underlying exception, which shows why the connection to the Claude API failed. `APITimeoutError`, raised on timeout, is a subclass of `APIConnectionError`, so it carries `cause` as well and a single `rescue` of the parent catches both:

```ruby
anthropic = Anthropic::Client.new

begin
  anthropic.messages.create(
    max_tokens: 1024,
    messages: [{role: "user", content: "Announce a 20-minute delay."}],
    model: Anthropic::Model::CLAUDE_OPUS_5_6
  )
rescue Anthropic::Errors::APIConnectionError => error
  warn "#{error.class}: #{error.cause.inspect}"
end
```

The logged class tells a timeout from another connection failure, and `cause` explains it.